**`auto` plus strict tools: which migrations to Claude Sonnet 5.6 need it**

`auto` combined with strict tools is the replacement for forced tool use in Messages API code that moves to Claude Sonnet 5.6. The swap is required when the starting model is Claude Sonnet 5, 4.6, 4.5, or 4, or Claude Haiku 5.5 or 4.5. Forced tool use returns an error on Claude Sonnet 5.6. Claude Sonnet 5.5 is the one starting model whose migration checklist omits this step.